# Decision guide: which Get Connector Usage field answers the question?

The Claude API endpoint `GET /v1/organizations/analytics/connectors` reports connector usage for Claude Enterprise organizations to API keys with the `read:analytics` scope. Its fields count different things, so the choice starts with the unit being asked about.

**In how many chats or sessions did the connector appear?** For Claude.ai, read `chat_metrics.distinct_conversation_connector_used_count`, which counts distinct conversations. For Claude Code or Cowork, read `distinct_session_connector_used_count` inside `claude_code_metrics` or `cowork_metrics`. Over a date range these figures are approximate, typically within 2%, and they are null on aggregated rows where no distinct count can be computed.

**How many tool calls read or wrote?** Use `read_call_count` for calls that a trusted read-only annotation marked read-only and `write_call_count` for calls that it marked not read-only. Calls lacking a trusted annotation are in `unclassified_call_count`. These are volumes of calls and say nothing about distinct users. Each call on a classified surface is counted once, so the three add up to the day's classified calls.

**Whose credential did people use?** Choose `managed_auth_distinct_user_count` for users on Enterprise Managed Auth, the organization-managed credential provisioned through the organization's identity provider and read from each request's token record. Choose `individual_auth_distinct_user_count` for users on a credential of their own, connected through their own consent flow. The individual field obeys the same measurement, attribution and null rules as the managed one.

**Which cut suits the credential question?** The answer turns on managed-token mint events, which occur when a managed credential is provisioned for a user's use of a connector. They carry a user but no surface. A `user_id` or `rbac_group_id` cut treats them as observed auth activity for the user the credential was provisioned for. A cut that groups or filters by `product` never counts them.